**Q: What does `--yes` actually mean on `ant apply`, and who gets to add it?**

At a terminal, the Anthropic CLI's `ant apply` (`ant` 2.18.0 or later) prints its plan for your Claude Managed Agents resources and asks (y)es, (n)o or (d)etails. In a shell with no terminal, such as a coding agent's, it prints the plan and exits with nothing changed. Adding `--yes` makes it apply.

The flag stands for the resource owner's approval of the plan. A coding agent working for a user shows the dry-run output first and adds `--yes` only after the user says to go ahead:

```sh
ant apply --dry-run -v agents/summarizer.md   # review this first
ant apply --yes agents/summarizer.md          # only after approval
```